`rbac_group_id` is the single path parameter of the Claude API's Get RBAC Group endpoint, a beta organization endpoint available only to Claude Enterprise organizations. It is a string, and it holds the ID of the RBAC (role-based access control) Group to retrieve. The value fills the last segment of the request path:

```
GET /v1/organizations/rbac_groups/{rbac_group_id}
```

An example of a group ID is `rbac_group_012rppKaSVsmTo6NqRDXQXNF`.